**`guided_legal_summary` and its five aspects**

`guided_legal_summary(text, max_tokens=8192)` is a Python function in the Claude Cookbook guide "Summarization with Claude" (August 2024) that asks `claude-sonnet-5-5` for a legal summary organized by category. Its prompt lists five aspects to focus on, requests bullet points under each one, and has the whole result wrapped in `<summary></summary>` tags. The document text comes last:

```python
prompt = f"""Summarize the following legal document. Focus on these key aspects:
1. Parties involved
2. Main subject matter
3. Key terms and conditions
4. Important dates or deadlines
5. Any unusual or notable clauses
Provide the summary in bullet points under each category. Wrap your entire summary in <summary></summary> tags.
Document text:
{text}
"""
```